**I figured a short reply like "Hello!" would stream from Claude as one event. I counted four for that block. Is something off?**

Nothing is wrong. The Claude Messages API wraps every streamed content block between a `content_block_start` and a `content_block_stop`, and puts one or more `content_block_delta` events in the middle. Even a brief text can be split:

```sse
event: content_block_start
data: {"type": "content_block_start", "index": 0, "content_block": {"type": "text", "text": ""}}

event: content_block_delta
data: {"type": "content_block_delta", "index": 0, "delta": {"type": "text_delta", "text": "Hello"}}

event: content_block_delta
data: {"type": "content_block_delta", "index": 0, "delta": {"type": "text_delta", "text": "!"}}

event: content_block_stop
data: {"type": "content_block_stop", "index": 0}
```

All four events share `index` 0, which marks them as the same block. Joining the two `text_delta` pieces in order gives "Hello!".